**One-to-one DMs with Claude Tag**

A one-to-one Slack DM with Claude Tag (Claude in Slack) runs on your own account. The session uses your own claude.ai connectors, and its usage bills to your seat. Work done in the DM is attributed to you, with one exception: pull requests are authored by the Claude GitHub App. Whatever Claude does in the DM stays outside both channel memory, which is what Claude learns in a channel for later threads to build on, and workspace memory.